Marcus, a longtime vi user, wants lowercase k to scroll up a side pane in Claude Code and capital K to jump to its top. He wrote `k` and `K` as two entries, and they don't behave as two different keys.

Claude Code parses key names in `~/.claude/keybindings.json` case-insensitively. A capital letter doesn't imply Shift: `K` is the same binding as `k`, and `ctrl+K` is identical to `ctrl+k`. To bind Shift together with a letter, the modifier has to be spelled out, as in `shift+k`.

His corrected block uses the `Pane` context, which applies when a pane drawn by a mod has keyboard focus:

```json
{
  "bindings": [
    {
      "context": "Pane",
      "bindings": {
        "k": "pane:scrollUp",
        "shift+k": "pane:top"
      }
    }
  ]
}
```